**Q: Our org has ZDR for the Claude API, and some analysts want to try Claude for Excel. Is their spreadsheet work covered too?**

No. Claude for Excel is not currently eligible for zero data retention (ZDR), the arrangement in which customer prompts and responses aren't stored at rest after the API response is returned, except where needed to comply with law or combat misuse.

Eligibility varies across Anthropic's products and features. Standard Messages API calls to `/v1/messages` are ZDR eligible, and Claude Code is eligible under two separate offerings, but Claude for Excel is not. Having a ZDR arrangement for the Claude API therefore doesn't bring the analysts' Claude for Excel usage under ZDR.